**What does the `start` skill in Anthropic's bio-research plugin have Claude do, step by step?**

It tells Claude that it is helping a biological researcher get oriented with the plugin, and gives five steps to follow in order:

1. Display a welcome message.
2. Check which MCP servers, the plugin's integrations with data sources and tools, are connected.
3. List the analysis skills available in the plugin.
4. Mention two optional MCP servers that are installed separately from binary files.
5. Ask the researcher how it can help.

The request for the researcher's goal comes last, after the tour of servers and skills. The skill file is `bio-research/skills/start/SKILL.md` in the anthropics/knowledge-work-plugins repository on GitHub.